**Walkthrough: How Aura Intelligence Put Amazon Bedrock to Work**

Aura Intelligence helps its clients study hiring trends, skills evolution, workforce dynamics and competitor benchmarks. Using Claude in Amazon Bedrock, it processes and analyzes over 200 million titles and industry pairings in multiple languages. Anthropic's case study describes how the company used the platform, part by part.

**Build on the existing stack.** Setareh Lotfi, Aura's technical leader, said, "We were already using AWS services, particularly SageMaker for our data science stack. Having Bedrock align with our existing tools reduced development complexity and enabled better collaboration between our data science and engineering teams."

**Customize for role mapping.** Two Bedrock capabilities, model customization and prompt management, were essential to Aura's role mapping project. The platform let Aura fine-tune foundation models on its proprietary datasets with no additional machine learning infrastructure to manage.

**Classify by location.** Aura's classifications run across geographies, from different metropolitan areas to different zip codes. Lotfi called tying the work down to smaller data subsets for user interaction crucial.

**Optimize operations.** Prompt caching and vector search capabilities improved Aura's technical operations.

**Scale across languages.** Automated scaling and pay-per-use pricing allowed Aura to expand its multilingual content classification efficiently while holding accuracy steady across languages.

**Stay inside AWS.** Because everything remained within AWS infrastructure, Aura maintained robust security while it scaled its AI capabilities.